`stop_reason: end_turn` on a `session.thread_status_idle` event does not always follow model output in Claude Managed Agents (beta). When a `user.interrupt` hits a child thread that is blocked on `requires_action`, meaning it waits on pending tool calls, the server closes those calls and re-emits the idle event with that stop reason directly. The model is never sampled in between. A dynamic workflow run's thread is not covered by this behavior and has interrupt rules of its own.